Deciding whether to leave your current Claude model ends with a side-by-side look at score and cost per completed task, and several checks come first. The newer model may carry data retention requirements. A bare edit of the model ID can trigger errors, which is why its migration guide needs working through. Your prompts need an audit against it, and effort (how much it thinks, calls tools and verifies) needs a sweep, since the default and the thinking per level may have changed. Together these steps form Anthropic's upgrade test.